To save a step, Marguerite planned to paste the address of the Claude installation file straight into the Microsoft 365 admin center instead of downloading it first. She administers Office for a mid-sized agency and does this with other tools.

With the Claude for Microsoft 365 add-in in Claude for Government (early access), the file in question is the manifest, a small XML document that tells Office where to load the add-in. The agency's host serves it here:

```text
https://<claude-for-government-host>/office/manifest-fedstart.xml
```

Marguerite should open that address in a browser, save the file, and upload the saved copy. Uploading means Microsoft's service doesn't have to reach the agency's Claude for Government host. The advice holds whether she deploys from **Settings > Add-ins** or from **Settings > Integrated apps**.